**A scheduled task whose cloud environment was archived**

Archiving a cloud environment, or losing your account's access to it, can stop a Claude Code cloud scheduled task (research preview) from starting. To confirm, choose **Edit** from the menu beside the task's name on its detail page: the cloud environment selector will say **Unavailable environment**, and selecting a replacement and saving is the fix. Where the selector doesn't say that, either try **Run now** or switch environments and save the change. The **History** warning for this problem is "The last run didn't start because its environment couldn't be found or used."